**Credit transfers, payment schedules, approval chains and rules from Claude**

Credit transfers have two tools named for them in one Claude marketplace connector for treasury data: `query_credit_transfer_batches` and `query_credit_transfer_templates`. Payment schedules have `query_payment_schedules`, and approval chains have `query_approval_chains`. Rules are split between `query_categorization_rules` and `query_sweeping_rules`. The connector that includes these six tools is Atlar, through which Claude queries a finance team's live data in the treasury platform of the same name.